**Adjusting effort between phases of a cached task**

A debugging agent may gather logs at one effort level and reason about the root cause at another. Editing the request's top-level `effort` at that boundary costs the cached message history on the Claude API. Claude Fable 5.1 and 5.2, Mythos 5.1 and 5.2, Opus 5, 5.5 and 5.6, Sonnet 5.5 and 5.6, and Haiku 5.5 (only with thinking on) accept the change inside the conversation, after the cached prefix. Send the beta header `mid-conversation-output-config-2026-07-01` and add a system message whose content array is empty:

```json
{"role": "system", "content": [], "output_config": {"effort": ...}}
```